"The AI investment firm" is an Anthropic guide that, under the heading "Back office: Fund finance and treasury", recommends where a fund finance team can begin using Claude. It names two good places to start. The first is the month-end close. The second is a shadow net asset value (NAV) calculation, meaning a NAV that the firm works out in parallel and checks against the figure from the fund administrator.